**Why a threaded agent might upload its whole history turn after turn**

Message threads (Claude API beta) exist so that requests carry only new messages, yet an agent with server-side fallback can end up resending everything repeatedly. It happens when a fallback model answers and the agent retries with identical settings: nothing is stored until the requested model replies, so each fallback answer leads to one more complete create request. Sticky routing toward the fallback model might prolong that on every turn. This pattern comes from repeating the same request, with `model` and `fallbacks` untouched, which is also what the SDK thread helper does.